CMEK (customer-managed encryption keys) on Claude Platform on AWS are registered and attached in the Claude Console. The external key endpoints, authorized through IAM actions, are also available. No separate validation step exists. The call that attaches a key to a workspace performs an encrypt/decrypt round, which validates the key implicitly, so a key policy problem surfaces at attach time and not at registration.